**Q: My Zoom Video SDK app builds on Linux, then dies at launch with "libvideosdk.so: cannot open shared object file". What are my options?**

There are two, according to the "Common Build Errors" page in the Zoom plugin, a partner-built Claude plugin in Anthropic's knowledge-work-plugins repository, which lists this as a runtime error.

One option is to add the SDK library folder to the loader path through the `LD_LIBRARY_PATH` environment variable, substituting your real path:

```bash
export LD_LIBRARY_PATH=$LD_LIBRARY_PATH:/path/to/lib/zoom_video_sdk
```

The alternative is to set RPATH, a library search path recorded in the binary, from CMake. The plugin sets both the build and install values to the same folder:

```cmake
set_target_properties(${PROJECT_NAME} PROPERTIES
    BUILD_RPATH "${CMAKE_SOURCE_DIR}/lib/zoom_video_sdk"
    INSTALL_RPATH "${CMAKE_SOURCE_DIR}/lib/zoom_video_sdk"
)
```